`storefront-mcp-server/` is the reference MCP server in Anthropic's commerce-agents repository. It sits over a `StorefrontBackend` and is the part of the Managed Agents shopping agent setup that a deployment replaces. It starts with:

```bash
python shopping-agent/managed-agents/storefront-mcp-server/storefront_mcp_server.py
```

Once running, it serves 127.0.0.1:8200/mcp and is reached through an HTTPS tunnel or the business's gateway. The identity section of the server's README describes the change that a production deployment makes.